**Q: I gave the self-hosted Agent Proxy its key and CA file and left everything else alone. Defaults are supposed to just work, so why won't it start?**

For Claude Code's self-hosted Agent Proxy, the defaults alone aren't enough. The listener needs TLS unless it's on a loopback IP address. Its default address, `:8080`, listens on every interface, so the TLS requirement applies and the proxy doesn't start.

You can bind the listener to a loopback IP address:

```bash
export SELF_HOSTED_AGENT_PROXY_LISTEN_ADDR=127.0.0.1:8080
```

Otherwise, set up TLS in exactly one way. Either set both `SELF_HOSTED_AGENT_PROXY_TLS_CERT_FILE` and `SELF_HOSTED_AGENT_PROXY_TLS_KEY_FILE`, or, when a load balancer or another proxy in front terminates TLS, set `SELF_HOSTED_AGENT_PROXY_TLS_TERMINATED_IN_FRONT` to `true`.